**Q: Which login method should we pick for Claude Desktop on 3P with Claude Platform on AWS?**

You have four choices:

- **AWS sign-in** lets each person sign in as themselves without AWS tools on their device. You supply your IAM Identity Center details.
- **AWS profile** suits developers who already work with the AWS CLI. Each device needs a named profile.
- **API key** is for trying out the connection. The key goes in the configuration and everyone shares that one long-lived key, so requests can't be tied to individual people.
- **Helper script** is for cases where a key can't be stored in the configuration. A script on each device prints the key.

Choose by who your users are and whether a stored key is acceptable.